`OTEL_RESOURCE_INCLUDE_HOST` is a Claude Code environment variable that adds machine identity to OpenTelemetry resource attributes. Set to `1`, it reports the machine's name as `host.name` and its ID as `host.id`; by default both are excluded. The variable requires Claude Code v2.1.326 or later. Claude Code reads it from the shell, user settings, or managed settings, and ignores it in project and local settings.

```bash
export OTEL_RESOURCE_INCLUDE_HOST=1
claude
```